Enterprise security and compliance teams can reach two kinds of Claude data programmatically: conversation content and activity events. Access to both comes through the Claude Compliance API. When Anthropic announced integrations between Claude and security and compliance tools on May 21, 2026, it said that all of the new integrations were powered by this API.